# Design note: from `query()` to a preview card

The Claude Agent SDK's AskUserQuestion HTML previews demo splits its work between a server and a browser client. `AskUserQuestion` is the tool Claude calls to ask a clarifying question, and a preview is an HTML fragment attached to one of its options.

**Server.** `server.ts` is a Node.js HTTP server that uses `ws` for WebSocket communication and `tsx` to execute TypeScript. It calls `query()` and maps the SDK's stream events to status updates. Its `canUseTool` callback catches each `AskUserQuestion` call, sends it to the browser, awaits the selection, and hands the result back to the SDK:

```ts
{ behavior: "allow", updatedInput: { questions, answers } }
```

**Client.** The browser side is a React 18 app built with Vite. Claude's text output is rendered with react-markdown. Previews follow another path: the `QuestionView` component in `client/App.tsx` renders `opt.preview` through `dangerouslySetInnerHTML`.

**Two layers of HTML cleanup.** With `toolConfig: { askUserQuestion: { previewFormat: "html" } }` set, Claude produces a styled `<div>` fragment for an option's `preview` field. The SDK strips `<script>` and `<style>` tags before the server's callback sees the fragment. The client then sanitizes the preview HTML with DOMPurify when rendering it. The first layer belongs to the SDK, and the second is code that the demo itself supplies.